**Can I use a `settings.read` hook in my Claude Code mod to inject permission rules and environment variables? I return both and neither seems to do anything.**

A `settings.read` hook can't apply either one. When a mod returns permission rules or `env` as Claude Code reads settings, the rules aren't checked on tool calls, and the `env` entries don't become environment variables. Don't count on rules returned this way to restrict a tool call. Put both the permission rules and the `env` entries in a settings file. For environment variables there is a second option, which is calling `$.env.set` from the mod. If some other key from your hook has no effect, the cause is different: start Claude Code with `claude --debug` and search the debug log for `settings.read`.